**The three MCP server primitives and who controls them**

A server built on the Model Context Protocol (MCP) has three core building blocks, called primitives: tools, resources and prompts. The clearest way to tell them apart is to ask which part of the application stack is in control of each one, because the answer is different every time. The model controls tools, the application code controls resources, and the user controls prompts.

*Tools* are functions under the model's control. With Claude as the model, Claude alone decides when to call a tool. The result comes back to Claude, which uses it directly to accomplish the task that it is working on.

*Resources* provide data, and the application is in charge of them. The app's own code chooses when to fetch resource data and what to do with it. Typically the data goes to one of two places: a user interface element, or the conversation, where it serves as added context.

*Prompts* are predefined workflows. A prompt runs because a person took an action in the interface, such as clicking a button, choosing an entry from a menu or entering a slash command. The user picks the moment.

| Primitive | Controlled by | Serves |
|---|---|---|
| Tool | The model | The model |
| Resource | Application code | The app |
| Prompt | The user | The users |

The second and third columns match. The part of the stack that controls an MCP primitive is also the part that the primitive serves: tools are there for the model, resources for the app, and prompts for the people using it.